**Preparing to switch runners to the egress rule**

The runner egress rule limits what Claude Code self-hosted runners can reach when they use the self-hosted Agent Proxy (public beta). To test before switching, use a separate test environment with its own key and proxy. If the proxy was already running, update every copy of it, then update the Claude Code that your runners start with. Unless existing runners need to register directly, test one runner next: apply the rule by its own tag, account, or pod selector before it starts, give it the proxy's address and hosts entry, and check that it passes the `/healthz` check.